Before any code exists for a construction-site safety assistant, its architect drafts design rules. The product will send a long rulebook and several tools on each call, plus details that change, such as a request ID. She wants the long part reused reliably.

Claude API prompt caching is a prefix match, where any byte change invalidates everything after it, and three design concerns follow. The system prompt stays frozen. The tool order stays deterministic, the same on every request. Volatile content is placed deliberately, because whatever follows a changed byte is lost from the cache.

Changes that break the cache without notice are called silent invalidators. Typical ones are `Date.now()` or a UUID in the system prompt, non-deterministic key ordering and a varying tool set. Her TypeScript SDK tests watch one number:

```typescript
console.log(response.usage.cache_read_input_tokens); // tokens served from cache
```

When it stays at zero across repeated identical-prefix requests, a silent invalidator is at work.